Each airflow simulation at a drone manufacturer occupies a compute cluster for half an hour. Restarting one because a request to Claude failed midway is expensive, and the engineer wants the job to survive.

The agent uses async tools on the Claude Messages API, so the simulation runs in the application while its call is marked `"running"`. In Anthropic's sample Python loop, the client's 10 retries usually take under a minute. When they run out, the loop ends and stops the running work.

To outlast that:

1. Catch overload and connection errors.
2. Send the request again while calls are running.
3. Put a delay between attempts and a limit on them.

Wrapping the Anthropic SDK in your own retry loop is normally advised against. This case is an exception because it keeps the running work alive.